**Q: Can I define helper agents directly in my code? I'd rather not ship separate files for them. I'm on the Claude Agent SDK for TypeScript.**

Yes. Those helpers are called subagents, and version 0.1.0 of the Claude Agent SDK for TypeScript added the `agents` option for defining them inline in code. It enabled dynamic agent creation with no filesystem dependencies, so your program can build the definitions itself.

Custom agent definitions gained more settings later: version 0.2.10 added the `skills` and `maxTurns` configuration options to them. If your definitions use either of those two options, you need 0.2.10 or later, while the `agents` option itself dates back to 0.1.0.